# Decision Guide: Finding a Place in MCP Without Writing Code

The Model Context Protocol (MCP) project does not rank code above other work. Documentation, specification text, triage, security work, community work and moderation carry the same weight as code toward every role on its Contributor Ladder. Pick the goal below that matches yours.

**You want to take part right away.** Nothing needs to be granted first. Filing an issue, joining a group discussion, improving documentation or helping another person makes you a Contributor, a role with no formal requirements and no waiting period. It brings no special access, but issues and group meetings are open to all.

**You want to triage and review.** Aim for Member, the role for established, active contributors. Members receive GitHub organization membership with triage rights, can be assigned issues and pull requests, and can use review commands such as `/lgtm`.

**You want to run a group.** Member status is again the step to take, because Members are eligible to serve as WG Lead or IG Facilitator, where WG means Working Group and IG means Interest Group. The ladder does not define those positions. They are defined, along with WG Member, in the Working Groups and Interest Groups document.

**You want to handle conduct matters.** The fitting role is Community Moderator, which covers Code of Conduct enforcement and incident handling. It comes with moderation tools on Discord and GitHub Discussions. This is a parallel track, and you must be a Member to enter it.

**You want to know how authority is divided.** The ladder leaves authority between contributor roles to MCP's Governance document.